**Q: What do the checkout and scan steps look like in the Claude Security pull request workflow, and can I swap in my usual checkout settings?**

Leave the checkout alone: the Claude Security plugin's sample workflow marks that step to be kept as it is. It sets `ref` to the pull request's head SHA, with `fetch-depth: 0` and `persist-credentials: false`. The scan step follows it and receives the Claude API key from the repository secret `ANTHROPIC_API_KEY`.

```yaml
- uses: actions/checkout@v5
  with:
    ref: ${{ github.event.pull_request.head.sha }}
    fetch-depth: 0
    persist-credentials: false

- id: claude-security
  uses: anthropics/claude-plugins-official/plugins/claude-security
  with:
    anthropic_api_key: ${{ secrets.ANTHROPIC_API_KEY }}
```

The sample passes further inputs, such as `suggest_patches` and `report`, in the same `with` block.